**Q: What exactly comes with the Tinydot plugin for Claude? Just commands, or more?**

More than commands. The Tinydot plugin in the Claude marketplace, which is for writing, editing, reviewing and customizing tinydot sites, bundles three kinds of components:

- **One connector:** Tinydot, which connects to mcp.tinydot.com.
- **Two skills:** tinydot-content, for content editing and publishing tasks, and tinydot-sites, for cases where the tinydot folder is not on the computer.
- **Six slash commands:** /customize, /draft, /edit, /import, /review and /sites.

The commands cover changing a site's settings and look, creating a page, editing a page, importing an external website, reviewing content, and listing sites.